Hana administers developer laptops at a logistics company. The engineering groups have built about thirty Claude Code plugins, and she has three worries about collecting them into one catalog. The code is unfinished internal work that nobody wants to publish, thirty might be too many for one list, and she doubts that every developer will remember to set it up.

A Claude Code plugin marketplace answers all three. A marketplace is a directory or repository with a `.claude-plugin/marketplace.json` file listing plugins and where to fetch each one. The repository can be private, so only people with access install from it. It can list as many plugins as its owner likes, so all thirty fit in one catalog. An administrator such as Hana can also require the marketplace on every machine instead of leaving registration to each developer.